**Which Claude Code command handles cleanups and which handles bugs**

For reuse, simplification and efficiency cleanups in Claude Code, the command to run is `/simplify`. Bugs and violations of CLAUDE.md belong to a different command, which version 2.1.328 narrowed, on most models, to those two categories alone. That command is `/code-review`. The same release gave its findings one of three labels on most models (Important, Pre-existing or Nit) and made every summary close with a suggested fix. When nothing turns up, its list shows the line "Code review found no issues."